The Claude Pro plan has a five-hour session limit and a weekly limit, shared across Claude and Claude Code, and it gives subscribers four options once those limits are reached. Upgrading to Max suits people who hit limits consistently and need more capacity for larger repositories. Enabling usage credits keeps Claude available on the Pro plan past the five-hour session limit or the weekly limit. Switching to a Claude Console account and purchasing API usage credits fits intensive coding sprints. Waiting until the limits reset is the remaining choice.